The address trust.dext.com is where the Claude marketplace listing for Dext sends readers in support of its claim of GDPR and ISO compliance. The same listing sets one prerequisite for a firm that wants to query its clients' bookkeeping data through Claude: it must have a Dext practice account in order to use the Dext connector.